The first message of a scheduled run on self-hosted Claude Managed Agents should tell the agent that nobody is there to answer questions. A scheduled deployment runs an agent at set times without anyone starting it, yet a run can still stop to wait for a person. Waiting for approval is costly, as it can hold a worker for an hour. Alongside that message, give the agent tools that need no approval.